An engineer at a grant-writing service for nonprofits set up a listener endpoint and waited for Anthropic to call it when a client was limited. Nothing ever arrived.

Claude Platform sends no webhook events when an enforcement action (a restriction or ban on a user profile, the record for one end customer) opens or ends. Polling does this job. On a regular schedule, the engineer lists user profiles with `enforcement_status[]=restricted` and `enforcement_status[]=banned`, paging until `next_page` is `null`. He then compares each profile's `enforcement_status` and `enforcement_actions` with the values saved from the previous run, and any difference marks a change.

One case is ambiguous. When a nonprofit's profile was in the last run but is absent now, either it shows no open action or it was deleted, so the absence alone doesn't prove the client is clear.